A backend developer cloned a repository that has a `.claude/skills` folder, opened a coding session in Claude Desktop, and saw Claude use one of those skills. He knows that his company reviews skills automatically and wonders why no result ever appeared for this one.

Skill scanning in Claude Desktop on third-party (3P) doesn't cover skills that aren't saved in the app at all. Claude Code skills in `.claude/skills` folders on the device are an example. A Code session in Claude Desktop still loads those skills, so they can be in use without any scan having read them. The repository's skill reached the session from the device's folder rather than through a save in the app, which is why it has no **Pass** or **Caution** result. Administrators who rely on scanning should count these folders as unscanned.